No successful prompt injection attack was demonstrated, by Anthropic or by external red teams, in independent evaluation of Claude Code running in auto mode, according to Anthropic. The finding comes with a limit stated alongside it: auto mode depends on classification systems, and Anthropic says it does not eliminate risk. Auto mode is the Claude Code setting where safeguards screen higher-risk actions and block those flagged as risky.